Claude Managed Agents (beta) targets long-running execution, that is, tasks lasting minutes or hours and involving multiple tool calls. It also handles work that repeats. Its scheduled deployments feature runs an agent on a recurring basis according to a cron schedule. A lengthy one-off job and a regularly repeated one are therefore both among the workloads this managed agent harness is best for.